**Q: Our app is going global. I figured we'd have to translate every comment into English first, or run one moderation model per language. Is that needed with Claude?**

No. Claude's multilingual capabilities let it classify content in various languages with no separate models and no extensive translation process. What you describe is the typical situation with traditional ML, where each supported language calls for its own model or heavy translation work. Human moderation has a parallel burden, since you must hire a workforce fluent in every language you support. Using Claude for content moderation streamlines the job for a global customer base, and wanting multilingual support without maintaining separate models is a key indicator that an LLM such as Claude is the right fit.